**Worked example: following the cache through a website testing agent**

An agent on the Claude API tests a storefront's checkout flow. It has the browser use toolset, the bash tool and the code execution tool. Prompt caching stores the request prefix in the order `tools`, `system`, `messages`, and a `cache_control` marker sets a breakpoint in that prefix.

**Setup.** The developer lists the browser use toolset last in `tools` and adds this field to the toolset entry itself:

```json
"cache_control": { "type": "ephemeral" }
```

The breakpoint lands after the toolset's definition. A member's `configs` entry would not accept the marker, because the members of a toolset load as one definition.

**Step 1: bash starts the test server.** Nothing tool-specific happens to the cache. Bash is a standard client tool, so only the general caching rules apply to it.

**Step 2: the first screenshot comes back.** Until now the conversation held only text. With browser use, screenshot presence affects the messages cache, in line with the general rule that toggling images between present and absent invalidates that level. The tools and system levels come earlier in the prefix and are not invalidated by this change.

**Step 3: code execution summarizes page timings.** The state of the code execution container is independent of the prompt cache, so the invalidation in step 2 says nothing about what the container holds. Code execution is a server tool, and because the request carries at least one `cache_control` marker, the API places an automatic breakpoint on its result before the next iteration of the agentic loop. That write always uses the 5-minute TTL (cache lifetime) and appears under `cache_creation.ephemeral_5m_input_tokens` in `usage`.